**Q: Am I right that the floor view in Claude for Manufacturing isn't real time? And what if last night's export never arrived?**

You are right: it is not live. The `daily-production-report` skill places the floor schematic below the report's freshness banner, and the schematic carries its own line:

"State as of the last export, [timestamp]. Not live."

When an export is missing, that is reported as the first row of the freshness banner. The machines on the schematic then show "no data". The skill does not fill them with yesterday's numbers. No-data machines are drawn in neutral grey and never as 0% OEE (overall equipment effectiveness).